**Q: We set a tough latency target for our Claude agent, plus no extra cost and no quality drop. What happens if all three can't be satisfied?**

You get a plain statement that the target can't be met within those limits, or that little can be gained inside them. `/claude-api latency-optimize` then shows what relaxing each limit would buy, for example moving the cost cap to "Up to double today's cost" or choosing "Allow a quality drop". Those figures are measured where the approved testing budget allowed it, and otherwise they are labeled as estimates. It never loosens a limit on its own to reach the target. Whether to give up some cost or some quality is your decision.